`github.com/anthropics/anthropic-sdk-go`, the bare Go module path without `/v2`, works with Claude Models on Google Cloud (Anthropic managed) at v1.83.0 or later. A project still on this path imports the beta client package as shown below. All imports must use one path, because code that mixes the bare path and the `/v2` path doesn't compile.

```bash
go get github.com/anthropics/anthropic-sdk-go
```

```go
import "github.com/anthropics/anthropic-sdk-go/googlecloud"
```